**Q: My understanding is that the ip-legal fto-triage skill checks my practice profile before doing anything else. Correct?**

Yes. The first instruction in the fto-triage skill, the freedom-to-operate triage in Anthropic's claude-for-legal ip-legal plugin, tells Claude to read the practice profile at this path:

```
~/.claude/plugins/config/claude-for-legal/ip-legal/CLAUDE.md
```

If that file contains `[PLACEHOLDER]`, the profile hasn't been configured, and Claude is instructed to stop and direct you to `/ip-legal:cold-start-interview`, the interview that writes the profile. The message for an unconfigured profile also offers a second choice: saying "provisional" runs the triage against generic defaults (US jurisdiction, middle risk appetite, lawyer role, no playbook), with the output tagged as provisional.